Hermoso Ad Research, a Claude marketplace plugin for researching ads and posts, discloses who authors its written output. According to its listing, an AI model run by Hermoso AI writes five kinds of result: competitor lists, teardowns, research summaries, video breakdowns and policy verdicts. The plugin's policy feature checks ad copy against Meta's advertising standards.